# Design note: always set `thinking` explicitly in a multi-model Claude client

**Context.** Our service uses the Anthropic Python SDK to send hard planning tasks to several Claude models, and thinking can help Claude with very hard work. We want adaptive thinking, in which Claude determines when and how much to think, on every call.

**Problem.** Leaving out the `thinking` parameter means different things on different models. Claude Sonnet 5.5 (`claude-sonnet-5-5`), Claude Sonnet 5 (`claude-sonnet-5`), Claude Opus 5 (`claude-opus-5`), and Claude Haiku 5.5 (`claude-haiku-5-5`) fall back to adaptive thinking. Claude Opus 4.8 (`claude-opus-4-8`), Claude Opus 4.7 (`claude-opus-4-7`), Claude Opus 4.6 (`claude-opus-4-6`), and Claude Sonnet 4.6 (`claude-sonnet-4-6`) don't think at all without it.

**Decision.** Every request names the adaptive type. Claude Opus 4.8 and Opus 4.7 offer no other thinking mechanism. Claude Opus 4.6 and Sonnet 4.6 could alternatively use legacy manual extended thinking, but adaptive lets them share one code path with the rest. We also request `display: "summarized"` so that thinking blocks carry a readable summary.

```python
import anthropic

client = anthropic.Anthropic()

def plan(model, task):
    response = client.messages.create(
        model=model,
        max_tokens=16000,
        thinking={"type": "adaptive", "display": "summarized"},
        messages=[{"role": "user", "content": task}],
    )
    for block in response.content:
        if block.type == "thinking":
            print(block.thinking)
        elif block.type == "text":
            print(block.text)

plan("claude-opus-5-6", "Plan a no-downtime move of a 2 TB orders table.")
```

**Tuning.** Adaptive mode has no token budget, so depth changes go through `effort` in `output_config`, as in `output_config: {"effort": "medium"}`. Before configuring `xhigh` or `max`, we confirm that the chosen model supports that level.